# A pairing session: is it safe to delete the EFS CloudFormation stack?

Nadia and Joon are retiring an Amazon S3 bucket that served as customer-owned storage for Enterprise Frontier Safeguards (EFS), a Claude Platform beta. It was set up with CloudFormation, and no workspace uses it anymore.

**Joon:** Deleting a stack makes me nervous. Won't the bucket go with it?

**Nadia:** No. Deleting the stack takes away Anthropic's access, but the bucket and its key are kept. Access comes from the bucket's IAM roles, and you remove those with the tool that made them, which for us is CloudFormation.

**Joon:** Which stack is it?

**Nadia:** Look at the deploy command we ran. Normally the name is `anthropic-storage-<RoleDigest>`. Our setup has fixed role names, so ours follows `anthropic-storage-<organization ID>`.

**Joon:** Can I do it now?

**Nadia:** Only if the delete of the storage destination, the bucket's entry in the Claude Console, has finished, or our Anthropic account team has said to proceed.

**Joon:** Suppose the account team clears it and we later want the bucket back. I'd redeploy the template.

**Nadia:** That wouldn't give Anthropic access again. A Terraform team could run apply and get the roles back, but with CloudFormation we'd have to contact the account team before selecting the bucket for any workspace.

**Joon:** I'd expect the save to fail if access were missing.

**Nadia:** Don't rely on that. With fixed role names, and also on Claude Platform on AWS, Anthropic skips checking a **Draining** bucket, one that workspaces used before, ahead of the save. The save could succeed while Anthropic can't write a thing. So nobody picks this bucket until the roles are back.